**The review bottleneck and the shaping of Code Review**

Code review is the step in which proposed changes, submitted as pull requests, are examined before they reach production. Anthropic's account of the problem, given when it made Claude Code's Code Review feature generally available in October 2026, is that coding agents keep raising the pace at which teams write code and the review bottleneck has not eased.

Anthropic described two sources of evidence behind the generally available version. The first is its own use of the product. The company runs Code Review on pull requests at Anthropic, and it says this practice shows where reviews slow its own engineers down.

The second source was the teams that used Code Review during the research preview. According to Anthropic, they said the feature was catching real issues before a human reviewer had looked at the pull request. Their requests concerned the reviews themselves, which they wanted to be quieter, sized to each change, and faster.

For general availability, Anthropic said it improved Code Review in three ways: it is faster, it is better at finding the bugs that matter, and it is easier to tune to each repository. The quality improvement includes the form of the output. Anthropic describes the findings as clear and concise, and says they state three things in a few sentences: the problem, what triggers it, and the fix.